**Briefing: reading the Spacefast plugin's tool list by verb**

Spacefast appears in the Claude marketplace as a plugin with the tagline "Build and share your AI work". By its own listing's description, it takes an idea and turns it into a website, dashboard, report or small web tool that can be shared, whether the user built the item in the conversation or made it beforehand. Most of its listed tool names start with a verb, which offers one way to sort a selection of them.

**Apply.** `applySpaceTagConfig` and `applyTeamTagConfig` are the tag config tools for the Space level and the team level. `applySpaceRuntimeChanges` shares the same verb.

**Approve and abandon.** Tag revisions have both verbs at both levels: `approveSpaceTagRevision` and `approveTeamTagRevision`, plus `abandonSpaceTagRevision` and `abandonTeamTagRevision`.

**Add and archive.** `addSpaceLabel` and `archiveSpace` each name a Space as their object.

**Analyze and acknowledge.** The list includes `analyzeSpaceSourceConnection` and `acknowledgeSpaceContentSync`.

**Cancel, ask and choose.** `cancelBuild`, `askDocs` and `choose_space` complete this selection. Among the names above, `choose_space` is the one written in lowercase with an underscore, while the others join their words with capital letters.